**What `md5` and `size_bytes` are computed over**

`md5` and `size_bytes` are two fields returned by the Claude API compliance endpoint `GET /v1/compliance/apps/projects/documents/{document_id}/metadata`. Both are calculated from the UTF-8 encoding of the project document's text. Because the hash and the byte count arrive with the metadata, a DLP (data loss prevention) consumer can dedupe documents or match hashes and does not have to download each document first.